While reviewing a colleague's pull request for a device check page, a QA engineer notices that the code starts audio, video and network tests and shows a result, but has nothing for ending them. The page uses the Zoom Probe SDK, Zoom's SDK for client-side diagnostics. The probe-sdk skill in the partner-built Zoom plugin for Claude, in Anthropic's knowledge-work-plugins repository, makes stop and cleanup the sixth and last step of the common lifecycle, after the final report is produced and readiness gates are applied. It names four calls for that step:

- `stopToDiagnose`
- `stopToDiagnoseVideo`
- `releaseMediaStream`
- `cleanup`

The earlier steps of the same lifecycle run `diagnoseAudio`, `diagnoseVideo` and `startToDiagnose`. The reviewer's comment can point out that the page is missing the final step and list these four names for the author to work from.